Cell references in the Claude for Excel sidebar are clickable. When Claude flags a cell such as Assumptions!C7, clicking the reference makes Excel jump to that cell in the workbook. The user should check the number there before agreeing to change anything. In a post-earnings model update, for instance, this is how to look at a flagged gross margin assumption before signing off on an edit.